**Q: I just clicked Launch Claude after pairing a new Slack workspace. How can I tell that it worked?**

Two places in the Claude Tag admin settings confirm it. First, go to **Claude's access > Channels > Slack** and look at the **Connected workspaces** list on the **General** tab: a successfully paired Slack workspace appears there with the status **Active**. Second, open the **Channels** tab under **Claude's access**, where the new workspace shows up as its own row. Seeing both means the pairing, which links that Slack workspace to your Claude organization so that `@Claude` can run there, is in place.